Since this morning, Farah's iOS app has been rejected whenever it tries to get into a Zoom meeting, and the log shows a 401. Her first instinct is to dig into the screen code.

The fast decision tree in the Meeting SDK iOS preflight runbook, part of the partner-built Zoom plugin for Claude, sends her elsewhere. It maps 401 or signature errors to three suspects: the backend signature claims, time skew, or an app credentials mismatch.

The runbook describes the Meeting SDK signature/JWT as backend-generated, so the claims are inspected where the server builds it. Farah would check those claims, check for time skew between clocks, and confirm that the Meeting SDK app credentials in use, the Client ID and Secret, are the ones that belong to this app.